**How much does the SDK do for me with Claude's async tools?**

*I assumed I'd register a slow function with the SDK's tool runner and it would manage the background part. What's left for me to write?*

The whole loop. The Claude SDK's tool runner doesn't support async tools, which is why Anthropic's async tool loop tutorial calls the Messages API directly. Its loop covers four jobs:

1. Run a slow tool in the background.
2. Answer wait calls, which are Claude's calls to the `wait` tool.
3. Send late results, the final results of calls first answered as running.
4. End the calls that the loop stops.

The tutorial takes about 15 minutes. Only certain models support async tools, so confirm that yours is among them before you build on this.